A workflow run's thread in Claude Managed Agents (beta) follows the rules for a subagent's thread when the session has async tools, and it adds rules of its own. One of them concerns stops. A stop other than the budget fails the thread, ends its scripts and closes its open calls. The closing extends to calls that wait on you, so those calls do not stay open for your answer.